**What a `default_installation_preference` write leaves behind**

Changing `default_installation_preference` on an organization-owned marketplace through the Claude Enterprise Plugins API produces a single `marketplace_updated` event. The plugins that inherit the new default get no events of their own, and their `updated_at` timestamps stay as they were. Repeating the value that is already stored has no effect. The exception is a marketplace that has never had a default: it displays `not_available` although no setting is stored, so whatever is written first counts as a change, including `not_available` itself.